**My Inference hooks parser crashed on an image. Which block fields can be null?**

Most of them. In the content blocks that Inference hooks (Claude Enterprise only) send to your AI security server, the exceptions are `type`, the `text` of a `text` block, and the `content` and `is_error` of a `tool_result` block. Other fields can be `null` whenever the value isn't known. The `tool_info` object on `tool_use` blocks behaves differently: it is left out rather than set to `null`.

An image is a typical trigger, because it arrives as an `attachment` block whose `file_name` and `text` are both `null`. Guard those reads. In Python, where `block` is one parsed content block:

```python
if block["type"] == "attachment":
    name = block.get("file_name") or ""
    text = block.get("text") or ""
```